**My personal preferences didn't follow me to the cloud**

Aiko, a freelance developer, keeps her default model and her own permission rules in `~/.claude/settings.json`, and a few overrides for one client project in `.claude/settings.local.json`. When she opens that project in a Claude Code cloud session, none of these choices show up.

The first file holds user settings, which cover every project on her machine. The second holds project local settings, which cover only her in one project and are kept out of git. A cloud session's environment reads neither of her copies. Both remain on her computer, and the local file is absent from the fresh clone that the session works on.

Aiko has two options. She can set an environment variable on the cloud environment. Or, for sessions that read the repository's shared `.claude/settings.json`, she can commit the key there, knowing it then affects everyone working in that repository.